**Claude sometimes talks to users through `SendUserMessage` instead of a normal reply. I assumed Claude Code's telemetry never captures that text as a response. True?**

Not on Claude Code v2.1.332 or later. A successful call to `SendUserMessage`, or to Cowork's `mcp__cowork__send_user_message`, produces a `claude_code.assistant_response` event with a `tool_use_id` attribute, and `response` holds the message text. Claude Code logs it before `PostToolUse` hooks run. The `tool_use_id` value is identical to the one on the call's `claude_code.tool_result` event, so you can pair the two.

You receive these events only while response text is included in the export. Set `OTEL_LOG_ASSISTANT_RESPONSES=1`, or leave it unset with `OTEL_LOG_USER_PROMPTS=1`. With responses redacted, these events don't arrive.